Showing how a base, budget or prior-period amount turned into the actual or current-period amount takes three pieces: the starting value, a list of contributing drivers each with a signed amount, and the ending value. The result is verified by confirming that the starting value plus the sum of all drivers equals the ending value. A chart built this way, with positive and negative contributors linking the two ends, is a waterfall or bridge chart, which the variance-analysis skill in Anthropic's finance plugin (knowledge-work-plugins repository) uses to visualize the decomposition of a variance.